**Choosing between your own criteria and Anthropic's list**

How a company on Claude Platform tests its customers for zero data retention (ZDR) depends on whether it holds Anthropic's written approval of its eligibility criteria. With that approval, the company evaluates every end customer against those criteria and keeps a record of the criteria used, the date of the check, and the outcome. Without it, the company obtains the resource Anthropic provides for matching, the eligibility list.